`meeting:write:meeting` and five related Zoom granular OAuth scopes cover the core meeting endpoints, according to the scopes reference in the partner-built Zoom plugin for Claude:

```
meeting:write:meeting        create a meeting
meeting:read:meeting         get a meeting
meeting:update:meeting       update a meeting
meeting:delete:meeting       delete a meeting
meeting:read:list_meetings   list meetings
meeting:update:status        update meeting status
```

Every one of the six also appears with an `:admin` suffix and with a `:master` suffix, as in `meeting:delete:meeting:admin` and `meeting:delete:meeting:master`.